**The `user-removed` handler in the Zoom plugin's Video SDK for Web example**

`user-removed` fires in the Zoom Video SDK for Web when a participant leaves. The example handler in the Zoom plugin, a partner-built Claude plugin, does two cleanup jobs for every user in the payload array. It removes that participant's UI, and it detaches their video with `stream.detachVideo(user.userId)`. The detach call is followed by an empty `.catch(() => {})`.

```javascript
client.on('user-removed', (payload) => {
  payload.forEach(user => {
    console.log('Left:', user.displayName);
    removeParticipantUI(user.userId);
    // Clean up their video
    stream.detachVideo(user.userId).catch(() => {});
  });
});
```